**Nobody knows what broke after the deploy**

Anil is on call for a travel-booking agent. Since the afternoon release, replies start later, and the logs show `usage.cache_read_input_tokens` at zero on every Claude API call. Five teams contribute to how the request is assembled, and comparing request dumps by eye has turned up nothing.

That field reports reads from the prompt cache, which lets the model skip reprocessing the repeated start of a prompt. When reads drop to zero and the reason isn't visible, cache diagnostics is the feature to use: it shows what changed.

The known causes give Anil a list to check the result against. A dynamic field such as a timestamp or request ID may sit at the top of the system prompt, an earlier turn may have been edited, or the tools, thinking, effort or model may differ between calls.